**Annotated diff: from an ordinary turn to a summarization call**

With on-demand compaction (Claude API, beta `compact-2026-09-04`), the server condenses the messages of an earlier request into a signed `compaction` block. The diff lists, by field path, how a research agent's saved turn request becomes a compaction request. In this example the request is streamed at `xhigh` effort.

```diff
  model                                  (unchanged)
  system                                 (unchanged)
  tools                                  (unchanged)
  thinking                               (unchanged)
  messages                               (unchanged)
- max_tokens: 4000
+ max_tokens: 64000
+ compaction: {"type": "summarize"}
- stop_sequences
- output_config.format
- tool_choice: {"type": "any"}
- output_config.task_budget.remaining
```

*Unchanged lines.* The summary is written on the conversation's own model, under the `system`, `tools` and `thinking` settings that the conversation already uses.

*Added field.* `compaction` is what requests the summary. It needs the `compact-2026-09-04` beta header, and so does each later request that includes the returned block.

*New ceiling.* A summary that gets cut off produces no block at all, so `max_tokens` should be at least 16,000. Streamed requests have higher recommendations at the top effort levels: 64,000 at `xhigh`, as here, and the model's output limit at `max`.

*Three removals for this call.* The API refuses a compaction request that includes `stop_sequences`, `output_config.format`, or a `tool_choice` whose type is `any` or `tool`.

*One removal that lasts.* `output_config.task_budget.remaining` returns a 400 on the compaction request, and it also returns a 400 on any request that holds the `compaction` block. The agent therefore has to stop sending it for the rest of the compacted conversation, which is a wider rule than the one for the other three fields.